A publisher of fantasy novels wanted Claude Sonnet 4 to check an entire series for continuity errors in one pass. In mid-August 2025 its developer hit a snag: the company ran its Claude workloads on Vertex AI, and the very large input size she had read about was not offered there yet.

The feature was the 1M token context window. It reached platforms in stages:

- On August 12, 2025, Anthropic launched beta support for it in Claude Sonnet 4 on the Claude API and Amazon Bedrock.
- On August 26, 2025, it became available on Vertex AI.
- Also on August 26, rate limits on the 1M window for Claude Sonnet 4 were increased on the Claude API.

From August 26 she could use the window on Vertex AI. The rate limit increase that day was announced for the Claude API.